`/v1/organizations/plugins` and `/v1/organizations/plugin_marketplaces` are the two path prefixes of the Plugins API, which is available only to Claude Enterprise organizations. Together they hold 18 endpoints spread over five resources. Four resources sit under the first prefix: plugins (five endpoints), plugin versions (four), installation settings (three), and shares (one). The fifth resource, plugin marketplaces, has five endpoints under the second prefix.